A plant manager has seen a production line stop after a single bad system change, and she asks whether Anthropic's deal with a large IT services firm takes that kind of risk into account. Anthropic's October 21, 2026 announcement of its partnership with HCLTech addressed the point directly. It said that in the industries HCLTech serves, which include manufacturing, financial services, healthcare and telecom, "a mistake is expensive and every change needs to be reviewed, logged, and approved." It also said the partnership was built to put Claude into that work with the controls designed for those environments. In concrete terms, HCLTech was designing each of its uses of Claude with guardrails and human review. These are Anthropic's statements about the partnership's design at the time it was announced.